A self-employed software tester, Mateo, has just registered for VAT, and his accountant asks that the number be on file for his Claude Pro subscription, which he purchased on the web. Mateo had been planning to attach a note with the number to every bill.

A note is unnecessary going forward, since a tax or VAT ID can be added to the billing details of a paid Claude account, including Claude Pro, Max, and Ultra plans. Anthropic's Help Center explains how in its article on adding a tax or VAT ID to a paid Claude account, at support.claude.com/en/articles/9889408.

Timing matters. Like every change to billing details, the added ID applies to future invoices only, and Anthropic can't edit or reissue an invoice that has already been issued. Mateo should add his number before his next renewal invoice is issued.